Claude Code has four deployment options: Anthropic Cloud (SaaS), Amazon Bedrock, Gemini Enterprise Agent Platform and Microsoft Foundry. Deployments through the three cloud providers integrate with an organization's existing IAM (identity and access management) configurations, and on AWS they add CloudTrail logging. VPC isolation and private endpoints may be available through the cloud provider; Anthropic states this as a possibility rather than a guarantee.